**Q: What kind of file makes sense to give Claude for a signal audit workbook? Does it have to be hiring data?**

A signal audit workbook checks which of your screening criteria actually predict success. For Claude Opus 5.5 to build one from your numbers, attach screening or pipeline data in CSV or XLSX format. In a hiring setting, that means candidate records, interview scores, hiring decisions and outcomes. Hiring is only one option, though: any data qualifies if you use a signal to screen or sort a population. The file is optional context, since Claude can diagnose your misunderstanding of a concept such as base rates through conversation without it.